**What goes into a Zoom create-webinar request**

A developer describing a new Zoom webinar can state its topic, type, start and duration at the top level of the JSON, and nest the video and registration options one level down. In the Zoom plugin's REST API webinars reference, from the anthropics/knowledge-work-plugins repository, those become `topic`, `type`, `start_time` (in the form "2024-01-15T10:00:00Z") and `duration`, with `host_video`, `panelists_video` and `registration_type` inside `settings`. This layout, filled with placeholder values, is the reference's example body for `POST /users/{userId}/webinars`:

```json
{
  "topic": "My Webinar",
  "type": 5,
  "start_time": "2024-01-15T10:00:00Z",
  "duration": 60,
  "settings": {
    "host_video": true,
    "panelists_video": true,
    "registration_type": 1
  }
}
```